# Questions and answers on the `k12-lesson-differentiation` skill

*The skill is part of anthropics/k12-teacher-skills. It has Claude build a teacher plan and three tier documents from one file, `differentiation.json`.*

**Do the tiers get different tasks?**
The core tasks are the same. Rule R6 requires the same context and core tasks across tiers, so scaffolding blocks and extension blocks are the only places where the three tier documents in the `documents` array diverge.

**Does every task carry a scaffold?**
No. Support tapers according to the R7 fade pattern, which shows up in the blocks themselves: a scaffold block for Task 1, a lighter one for Task 2, and none for the tasks after that.

**A rendered Word worksheet needs a fix. Is the document edited directly?**
It is not. On the Word path the skill bars Claude from editing generated documents and from writing layout code. The fix is made in `differentiation.json` and the set is rendered again.

**Is Claude meant to read the renderer's code to learn how it works?**
The skill says no opening, `cat`, `head` or `grep` of anything in `scripts/`. The renderer's behavior is fully specified in `rendering/docx.md`.

**What if a teacher wants a slide deck or a landscape poster?**
On the Word path this triggers a fallback, but only when the user explicitly asks for an artifact or layout the bundled renderer cannot express; a different document type is another example. Claude then writes bespoke generation code from scratch for that artifact, takes the content from the same `differentiation.json` (especially its `shared` block) and lets the user know the path is slower. On the canvas, such pieces are just additional artboards.